A supervising attorney at a civil rights clinic is deciding whether to let students use an AI drafting aid. Before agreeing, he wants to know what it does from start to finish.

The `memo` skill in Anthropic's legal-clinic plugin (Claude for Law School Clinics, in anthropics/claude-for-legal) gives Claude a fixed order of work after it loads the clinic's context and reads the case facts. First, it frames the legal issues as questions. Second, it scaffolds IRAC (Issue, Rule, Application, Conclusion) for each issue: Rule blocks are marked RESEARCH NEEDED, the Application consists of STUDENT ANALYSIS prompts, and the Conclusion is blank. Third, it lists strengths, weaknesses and open questions, and adds a research gaps summary.

The sequence reflects the skill's design, which is to structure the memo and leave the analysis to the student.